# Install scopes for Claude Code plugins

A plugin adds skills, agents, hooks, and MCP servers to Claude Code. Each installation has a scope, which decides who gets the plugin and where. Every scope records the plugin in a settings file of its own.

| Scope | Enabled for | Settings file |
| :- | :- | :- |
| User | You, in every project on this machine | `enabledPlugins` in `~/.claude/settings.json` |
| Project | Everyone who works in the repository | `.claude/settings.json`, which you commit |
| Local | You, in this repository only | `.claude/settings.local.json` |

Project scope is the only one that reaches other people, and it has a limit. The committed entry switches the plugin on for collaborators, but it does not download anything to their machines. Each collaborator runs this command once per clone:

```bash
claude plugin install <name>@<marketplace> --scope project
```

A single plugin can be set in more than one of these files. When that happens, the narrower setting wins. Local overrides project, and project overrides user. A team's committed choice therefore takes priority over a developer's machine-wide setting, while that developer's local setting for the repository takes priority over both.

Scopes belong to settings files, and those files are shared between surfaces. On one computer, the Claude Code terminal, the desktop app's local sessions, and the VS Code extension all read the same ones. Someone who installs a plugin at user scope from VS Code finds it available in the terminal and in the desktop app's local sessions without installing it again.